Custom data retention controls, audit logs, and project visibility and sharing are governance topics for admins of a Claude organization. Each has a Help Center article: "Custom data retention controls," "Access audit logs," and "Project visibility and sharing." Claude Academy includes these three in the reference list on its "Set up and govern Claude" page, which covers identity, governance, spend, and enablement.